The character restrictions in SEP-2243, the Model Context Protocol (MCP) proposal for HTTP headers on the Streamable HTTP transport (created 2026-02-04, Final), follow RFC 9110. A header field value may consist of visible ASCII characters (0x21-0x7E), space (0x20) and horizontal tab (0x09). Four things are explicitly prohibited: carriage return (`\r`, 0x0D), line feed (`\n`, 0x0A), the null character (`\0`, 0x00), and any character outside the ASCII range (> 0x7F). The SEP is a record of the accepted design, and the current specification governs where the protocol has since changed.